# Briefing for Deal Desk workshop helpers

**What participants have.** They work in `production-ready-agent/starter` from Anthropic's cwc-workshops GitHub repository, the app built during the Claude Managed Agents workshop. They launch it with `bun install && bun dev` and open http://localhost:3000. Their job is confined to seven TODOs in the `app/api/` route handlers, as the UI, event reducer, agent definitions and provisioning scripts are supplied complete.

**Red error blocks are expected.** An unfinished handler ends in `return stub("TODO n", "...")`, producing a 501 in the dev-server log and a red block in the UI that names the TODO. The fix is to write code between the comment that sketches the SDK call and the stub line, which then becomes unreachable.

**TODO 5 follows a different pattern.** In `app/api/stream/[id]/route.ts`, the participant receives a `write(event)` callback from `lib/sse.ts`, fills in the loop and deletes the `throw`. The helper file takes care of the SSE protocol and deduplication. The loop combines `client.beta.sessions.events.list()` and `.stream()`, and the README gives the order as live tail first, then backfill from history, then `READY`, then tailing. Sub-agent thread tabs appear once this works, and their per-thread streams in `stream/[id]/thread/[threadId]` have the same shape.

**One file holds two TODOs.** `app/api/session/[id]/route.ts` contains TODO 4, `client.beta.sessions.retrieve(id)`, which gives the polling right rail its status, agent config, tools and outcome evaluations. It also contains TODO 7, `client.beta.sessions.delete(id)`, behind the Delete button and its confirm step.

**When someone is stuck,** a diff against the reference helps:

```bash
diff -u app/api/sessions/route.ts ../solution/app/api/sessions/route.ts
```